**Decision guide: batch the compiler or dissolve Step 4 in the Claude Code Migration Kit**

The Claude Code Migration Kit offers two positions for the check that grades translated code. Its README gives the rule for choosing: "every referee has a price, and the price decides its position in the loop."

*Is the target language's typecheck cheap?*

**No: batch it.** Step 3 (Translate everything) starts from `prompts/04`, a deliberately brief kickoff, since the rulebook of translation decisions already serves as the prompt. Nobody runs the compiler during this step. Step 4 (Compile), driven by `prompts/05-survey-build.md`, then performs one scripted survey build over the whole codebase. The resulting error list becomes a machine queue, sliced by module and ordered leaves-to-root. Fixer agents work through it in parallel with no compiler access, a daemon owns the build and is the sole process to run it, and the cycle continues until the build is clean.

**Yes, as with TypeScript or Go: dissolve it.** Step 4 folds into Step 3, and the typechecker runs inside every unit's loop instead of in a batch.

*If dissolving, is `.claude/settings.json` installed in the target repo?*

**Yes.** That file holds the denies, the configured bans on expensive operations. Edit it at the gate (the human sign-off point between phases) and remove the typecheck denies so that the loop may run the typechecker.

**No.** Install it before going further. Dissolving is an edit to that file, so without it there is nothing to edit, and the dissolve proceeds silently with no guardrails at all. One early run of the kit went that way from end to end. The README's instruction is "Install first, then dissolve."